After a choir's volunteer publicist finishes a concert promo, the director calls to say the start time has moved by an hour. She worries that a video made through a chat is a fixed file she will have to rebuild from nothing, and she also wants a place to keep it.

With Picsart Media Studio, a plugin in the Claude marketplace for creating, editing, and rendering videos and images in Claude, the work stays open to change. The listing states: "Every result is an editable scene you can refine and render again." The publicist can therefore refine the existing scene with the corrected time and render it once more.

For storage, the listing says results can be saved to the user's Picsart Drive, so the revised promo can go there.